**What's actually inside `production-ready-agent/`? The folder name doesn't say much.**

That directory of anthropics/cwc-workshops holds the Code with Claude workshop *Deal Desk*, a chat-first UI over a multi-agent M&A (mergers and acquisitions) research team on Claude Managed Agents. A coordinator delegates work to four research sub-agents that run in parallel. It also reads lessons from prior deals out of a memory store, reaches Linear via MCP, and emits a graded investment thesis. While this happens, the UI streams every event and every gated tool call.